How much context does an installed but unused Skill take from Claude? Just enough for its name and its description, and that remains so until a request triggers the Skill. This small footprint is why an environment can hold many Agent Skills (packages of instructions and resources) with no context penalty. The name and description come from the Skill's YAML frontmatter metadata, which is placed in the system prompt at startup so the Skill can be discovered.